**Browser use executors and the approval check**

The executor is the part of your application that carries out calls from Claude's browser use tool (`browser_toolset_20260801`), and it is where human approval should be enforced. Have a person confirm consequential actions and anything that needs affirmative consent: purchasing, modifying accounts, messaging and accepting terms. Run the check before each individual call. Checking once per turn is not enough, since a single turn from Claude can carry several calls.